# Troubleshooting: organization webhook endpoints in the Anthropic TypeScript SDK

These entries cover the beta resource `client.beta.organization.webhooks`, which manages an organization's webhook endpoints under /v1/organizations/webhooks.

**The result of `create` was annotated with the wrong type.** Creation has a return type of its own. `client.beta.organization.webhooks.create({ ...params })` performs POST /v1/organizations/webhooks and returns `BetaNewOrganizationWebhookEndpoint`. The similarly named `BetaOrganizationWebhookEndpoint`, without `New`, is what `retrieve` and `update` return.

**The list type name is hard to find.** `client.beta.organization.webhooks.list({ ...params })` performs GET /v1/organizations/webhooks and returns `BetaOrganizationWebhookEndpointsPage`. That name ends in `Page`, so a search for a `PageCursor` suffix misses it.

**A request log shows POST where PUT or PATCH was expected.** This is normal. `update(webhookEndpointID, { ...params })` uses POST on /v1/organizations/webhooks/{webhook_endpoint_id}. On that same path, `retrieve(webhookEndpointID, { ...params })` uses GET and `delete(webhookEndpointID, { ...params })` uses DELETE. A deletion returns `BetaDeletedOrganizationWebhookEndpoint`.

**The endpoint needs a new signing secret.** A dedicated method handles this for an existing endpoint:

```ts
const secret = await client.beta.organization.webhooks.regenerateSigningSecret(
  webhookEndpointID,
  { ...params },
);
```

The call goes to POST /v1/organizations/webhooks/{webhook_endpoint_id}/regenerate_signing_secret. What comes back is a `BetaOrganizationWebhookEndpointSigningSecret` rather than an endpoint object, so the variable needs that type.

**A method cannot be found on the client.** Check the full chain of names. All six methods are beta and are reached through `client.beta.organization.webhooks`. The SDK method name is camelCase (`regenerateSigningSecret`), while the URL segment is snake_case (`regenerate_signing_secret`).